**One compaction routine for all four thread platforms**

Message threads are in beta on the Claude API, Claude Platform on AWS, Claude Models on Google Cloud (Anthropic managed), and Microsoft Foundry. A team that deploys to several of them, or switches among supported models, can shorten conversations the same way everywhere: generate a recap in application code, put it in a normal message, and send it with `system` and `tools` in a fresh request that has `"thread": {"type": "create"}`. No additional beta header is involved. This is the "write your own summary" approach to compacting a thread.